candidate-debrief is a skill in the Greenhouse plugin for Claude that works on one candidate at a time. It first compiles an evidence brief from that candidate's Greenhouse scorecards. Afterward it records the decision that the user states, either as a note or as a stage move, and it does so only after the user confirms. Its description gives "prep the debrief for Priya" as an example request.